**Q: I'm new to all this, so sorry if it's obvious. If Synthesize Bio's data comes out of a model instead of a lab, surely they only intend it as placeholder data for trying things out?**

That is not how Synthesize Bio presents it. Its listing in the Claude marketplace makes a stronger claim: "You can use this gene expression data just as if you had done a laboratory experiment on human samples." The data in question is generated by the platform's Gene Expression Model (GEM) from a natural language description of an experiment, and it comes from what the listing calls a "virtual human". Keep the attribution in mind: the statement that GEM's output can be used like laboratory results is Synthesize Bio's own claim about its product, made in the plugin's listing.